**Merge behavior for Claude Code plugin components**

Merge behavior describes what Claude Code does once it has found a plugin's components in both the default locations (such as `./commands/` and `./agents/`) and the custom paths listed in the `plugin.json` manifest. Components from all locations load, and every discovered component registers. Nothing is overwritten in the process. The caveat is that name conflicts cause errors.